**Aren't the things people make on Lovable all commercial startup products? I doubt anyone uses it for emergency or humanitarian work.**

Anthropic's case study on Lovable reports two examples that contradict that. A team in Portugal built a coordination platform on Lovable so that it could respond quickly to multiple weather emergencies. Doctors Without Borders staff working in the Amazon jungle run their scheduling and inventory on software that they built themselves, and they adjust it as they use it. Lovable is the platform that turns plain-language app descriptions into software, which users refine through conversation.